**I'm new to connectors. Does Zoom for Claude just look things up, or can it help with the work around a meeting too?**

It helps with the surrounding work as well. The Zoom for Claude connector, listed in the Claude marketplace, can be used to generate agendas, capture notes, identify action items, and follow up. For follow-up, it draws on a meeting's transcript, its summary, and the shared materials. As an example, after a Zoom project review you could ask Claude to list the action items and then draft a follow-up using the transcript and summary. Those uses sit alongside the connector's search and retrieval features, such as natural-language meeting search.